**Questions about living with a Claude-made Home Screen widget**

These answers cover the custom widgets that Claude builds in a chat in Claude for iOS, in beta on Pro, Max, and Ultra. They are separate from the Claude widget that starts a new chat, dictation, or a photo.

**Why does my widget say "Usage limit reached"?**
You have passed your plan's usage limit, the widget asks Claude for answers, and there are no usage credits to draw on. With credits on, new widgets, changes, answers, and safety checks past the limit use them, even when the app isn't open. Auto-reload, if you enabled it, can then buy more.

**Why does it say "This widget isn't available for this account"?**
Your plan doesn't include widgets. After a plan change, the message appears when you next open the app. A plan with no scheduled tasks keeps the widget's task saved without running it. On a plan that has them, go to Scheduled and delete the task.

**Could a card number appear in a widget?**
It could. Claude is told to keep passwords and bank, card, or government ID numbers out, yet text from a connected app can still display one.

**How do I report a widget?**
Tap it on the Home Screen away from its buttons, or open it in Artifacts. Tap "···," then "Report content."

**How do I take it off the Home Screen?**
Touch and hold it, then tap "Remove Widget" and "Remove." The widget isn't deleted, and its scheduled task isn't stopped.